One instance of Dario's report-building MCP server is swamped. His current fix is to fail a running tool call so that the client starts over elsewhere, which throws away a lot of finished computation.

The load-shedding use case of Model Context Protocol proposal SEP-2322 (Multi Round-Trip Requests, created 2026-02-03) preserves that work. Overloaded instance A sends an incomplete response with its accumulated state in `requestState` and leaves out the `inputRequests` field, since it has nothing to ask:

```json
{
  "jsonrpc": "2.0",
  "id": 1,
  "result": {
    "resultType": "input_required",
    "requestState": "foo"
  }
}
```

The client retries the original request with `requestState` attached. The load balancer routes it to instance B, which must validate the state as on any request. Instance B then resumes the computation where A left off instead of starting from scratch, and eventually returns a complete response.